**Claude Skills API: a two-level layout**

The Claude Skills API is organized into skills and, nested beneath each skill, its versions. Each level supports the same four actions.

| Action | Skill level | Version level |
| --- | --- | --- |
| Create | `POST /v1/skills` | `POST /v1/skills/{skill_id}/versions` |
| List | `GET /v1/skills` | `GET /v1/skills/{skill_id}/versions` |
| Get | `GET /v1/skills/{skill_id}` | `GET /v1/skills/{skill_id}/versions/{version}` |
| Delete | `DELETE /v1/skills/{skill_id}` | `DELETE /v1/skills/{skill_id}/versions/{version}` |

That gives eight endpoints in all, four at each level. The Skills API is out of beta and requires no beta header.